Claude Cowork's working folder comes with both read and write access. The moment a user picks a folder on their computer, Claude is automatically authorized to open the files in it, edit them, create new ones and organize them. Attaching files to a message is different: with a working folder, Claude goes beyond reading what is there and puts finished work back in the same place.